Recovering from an expiry 401 in the Anthropic Ruby SDK (gem versions through at least 2.22.0) does not call for replacing a CLI sign-in with an API key. Passing the `expires` time shown in `ant auth status` leaves the underlying sign-in valid; it only needs renewing, which the gem never does. A fresh `ant auth login` is the fallback for when renewal fails. The first thing to run is:

```bash
ant models list
```